Claude Duet, a research preview of Claude that you message like a person (available by waitlist on Pro, Max, and Ultra plans in the US, India, Indonesia, Brazil, and Japan), works with three partner services: Stripe, Link, and Shop Pay. With Stripe, it checks your account for unpaid invoices and drafts reminder emails for you to approve. That work goes through the Stripe connector, which is separate from Link. Link is Stripe's digital wallet and Shop Pay is Shopify's wallet, and Claude Duet uses either one to pay for purchases you approve.